**Keeping HTTP proxies from returning outdated Claude Code policy**

An HTTP proxy sitting between a developer's machine and Anthropic's servers could answer the request for organization settings with an old stored response. Claude Code addresses this in its server-managed settings fetch (a Teams and Enterprise feature) by marking the request so that intermediate proxies don't hand back stale content. The header it sends is `Cache-Control: no-cache`.